**If the status is `connected`, can I skip billing error handling?**

*With Claude Platform OAuth linked billing, I call `GET /v1/user_profiles/{id}` first and only send the Claude API request if the profile comes back `connected`. That guarantees the customer gets billed, so I don't need to handle billing failures afterward. Correct?*

That's a mistaken assumption. A `connection_status.type` of `connected` tells you that a connection between the customer's Claude organization and your app is active. It makes no promise that a given request bills the customer. In the linked billing beta, your app has to handle the `403` codes and the two `402` billing errors on every request that bills a customer, whatever your earlier status check returned. Put that handling in the code path that sends the request.